Players of a fantasy game ask an in-game lore keeper about the world's history, and the reply scrolls in live. The studio wants links to lore book passages to appear during the scroll, without a second request afterward.

The Claude API's citations feature works with streaming. In a streamed Messages API response from `claude-opus-5-6` or any other active model, citations come inside `content_block_delta` events, with a delta whose type is `citations_delta`. One delta holds exactly one citation, and the client appends it to the `citations` list of the current `text` content block. In Python, with the event parsed as JSON and `block` as the client's record of that text block:

```python
def on_delta(event, block):
    delta = event["delta"]
    if delta["type"] == "citations_delta":
        block.setdefault("citations", []).append(delta["citation"])
```

Appending matters: a block backed by several passages gets several deltas, and overwriting would keep only the last.